`thinking: {"type": "disabled"}` is the Claude API setting that turns thinking off. On Claude Opus 5, where thinking is on by default, the setting is accepted only when effort (the parameter that controls how much the model thinks) is `high` or below. Sending it together with effort `xhigh` or `max` makes the request fail with a 400 error. An integration on Claude Opus 5 that needs either of those two effort levels has to leave thinking enabled.